Seven angles make up the market study that Anthropic's research-agent demo performs on an industry. The study starts with Current State of the Market and Emerging Trends, then moves to Technology Trends and Consumer/Business Behavior. Regulatory and Policy comes fifth, Investment and Funding sixth, and Expert Predictions closes the list. Together these are called the Trend Analysis Framework, laid out by the `/market-trends` slash command in the claude-agent-sdk-demos repository.